A bootcamp student named Tomás has cloned the anthropics/claude-agent-sdk-demos repository onto an old laptop and wants to try the chat example. Before typing any commands, he wants to know what his machine must have in place.

The Simple Chat App, a demo built on the Claude Agent SDK with a React frontend and an Express backend, has two prerequisites. The first is Node.js 18+, so a laptop with an older Node.js release needs an upgrade. The second is Claude Agent SDK credentials, which Tomás supplies by setting the `ANTHROPIC_API_KEY` environment variable.

In a bash shell, that looks like this, with his own key in place of the placeholder:

```bash
export ANTHROPIC_API_KEY=your-key-here
```

Once Node.js is at version 18 or later and `ANTHROPIC_API_KEY` is set, he can go on to `npm install` and `npm run dev`.